The reach of a self-hosted sandbox in Claude Managed Agents (beta) ends at tool execution. A worker, the program you run on your own machines, carries out the agent's bash and file calls, but the conversation is not stored only with you. Conversation history and tool results go to the Managed Agents service that Anthropic operates, just as they do from a cloud environment. Sending them there is how the model receives the result of each tool call. On Amazon Bedrock, AWS operates the service instead.